Some organizations route the Claude desktop app through an inference provider of their own, so that model inference goes to a provider the organization has configured. The name for this arrangement is Claude Desktop on third-party, abbreviated 3P. Its built-in Microsoft 365 connector was extended to SharePoint lists and HTML pages, OneNote, and sharing links in a changelog announcement of Dec 10, 2026.